An Owner named Marta gets a request from the mobile team: the Claude Code cloud sessions they run in their team-wide setup can't reach a host they need. Her organization has the unified HIPAA configuration applied, and her first instinct is to look for an organization-wide network switch.

The right place is the shared cloud environment, the configuration those sessions run in. Marta goes to the **Cloud environments** page in admin settings (claude.ai/admin-settings), opens that environment for editing, and selects **Limited** under **Network access**. She leaves the **Allow network egress** toggle at **Organization settings > Capabilities** as it is. That toggle belongs to the procedure for personal environments, and shared environments don't get the domains allowed there. With **Limited** selected, she allows hosts through **Allow package managers**, **Allowed domains**, or both, and then saves so a developer can start a new session.